A customer of a furniture assembly manual generator cancels an order, but agents keep churning through it in the background. The operator has to stop that job without disturbing another one in the same session.

On self-hosted Claude Managed Agents, such work is a workflow run: the background execution of a script that an agent wrote under dynamic workflows (beta). The server's `sched` command manages runs. Start by listing the open ones to get the session ID and run ID:

```bash
cma-server sched -config /etc/cma-server/config.yaml runs
```

It runs on the server, through `kubectl exec` on Kubernetes or `docker compose exec` on Docker Compose. Repeat it with `runs` replaced:

- `end-run <session-id> <run-id>` ends a single run, which suits this case.
- `end-run <session-id> --all` ends every run of the session.

Check the IDs first, since an ended run cannot be resumed. The session's agent can also still start another run.